More young people in Burkina Faso were coming in to seek services after frontline workers changed the way they talked with youth about STI (sexually transmitted infection) prevention and response in health facilities. The health team learned this by noticing a spike in a visualization and quickly checking with those workers. What could have looked alarming turned out to confirm that the modified outreach was working. By the account of Kristy Crabtree of the International Rescue Committee (IRC), the tool that surfaced the spike was an offline dashboard created with Claude in the IRC's Burkina Faso pilot.